**Getting 400s, and once a 413, when creating Claude Managed Agents sessions with `initial_events`. What should I check?**

Claude Managed Agents (beta) rejects a session create request carrying `initial_events`, the events seeded at creation, in these cases:

| Problem | Status |
| --- | --- |
| Two or more `user.define_outcome` events | 400 |
| A `user.define_outcome` event that lacks a `rubric` | 400 |
| Over 100 file-sourced `document` content blocks | 400 |
| Request body larger than 32 MB | 413 |

The limit of 100 document blocks is counted across the whole list, so spreading them over several messages doesn't avoid it. Your 413 points to body size. For the 400s, confirm that there is at most one outcome event and that it includes a `rubric`, then count the file-sourced documents.